**Q: Does the Claude API's Create Service Account call have any error codes of its own, and where in the response do I read them?**

It has one specific code: `sandbox_egress_restricted`, which comes with HTTP status 403. The code appears in the response body as the value of `error.details.error_code`, so read that path when `POST /v1/organizations/service_accounts` answers with a 403.

Your error handling should cover more than this code. Like any method, the endpoint can also return the Claude API's general HTTP errors. It also returns HTTP 409 when the `name` you send duplicates the name of another service account in the organization.